**From alert JSON fields to readable text in a C# MCP tool**

Several weather alerts can come back as one block of text, each showing Event, Area, Severity, Description and Instruction, with a `--` line between alerts. Those labels map to the National Weather Service fields `event`, `areaDesc`, `severity`, `description` and `instruction`, which sit inside each alert's `properties` object. This output is produced by `GetAlerts`, a tool (a function an LLM can call) in the C# weather server of the Model Context Protocol (MCP) tutorial. It reads the fields like this and uses `"\n--\n"` as the `string.Join` separator:

```csharp
JsonElement properties = alert.GetProperty("properties");
// the Area line:
// Area: {properties.GetProperty("areaDesc").GetString()}
```